**Q: Am I right that BambooHR's tools for Claude include one for commenting on a job application, and not just reading applications?**

You are right. Among the hiring tools on the BambooHR listing in the Claude marketplace is `create-application-comment`. It appears with three hiring tools whose names begin with `get-`:

```
get-applications
get-application-details
get-job-summaries
create-application-comment
```

The listing describes the hiring side as reviewing applicants and where they sit in the pipeline. Time off also has a tool with a `create-` name, `create-time-off-request`, and the listing says that Claude can submit and approve time off requests. Each request runs as the BambooHR user who connected.